**Our monorepo has `.claude/` folders in several subdirectories. What does Claude Code do when names collide?**

Claude Code 2.1.178 set the rules, and they differ by type. Skills in nested `.claude/skills` directories load when you work on files there. If a nested skill's name clashes with another, it appears as `<dir>:<name>`, so both skills stay available.

Agents, workflows and output styles are resolved differently: with nested `.claude/` directories, the one closest to the working directory wins a name collision. Saving a workflow at project scope targets the closest existing `.claude/workflows/` directory.